**My understanding is that `ant apply` looks upward through parent directories for a lockfile, so a stray one high up in claude-quickstarts can affect the demos underneath. Correct?**

Correct. `ant apply` finds a `claude-lock.json` lockfile, the file that records the IDs of created resources, in any directory above the one it runs from. In anthropics/claude-quickstarts, running `ant apply .` from `managed-agents/self-hosted-sandboxes/` would leave the lockfile in that parent directory. Every demo below it would then record its IDs in that file, and each demo's own `start.sh` does not look there. This is one of the two reasons the webhook-demo README says to run the command from `webhook-demo/`. The other is that applying from the parent also creates other demos' agents and environments.